The `submit-solution` skill in anthropics/cwc-workshops tells Claude to ask a StockPilot workshop attendee three questions before touching git, either with AskUserQuestion or in plain conversation:

1. "Which subagent approach did you go with for cycle 3?"
2. "What was the hardest part of the workshop?"
3. "One thing you'd change about it?"

Claude is to hold onto the answers, because they go into the body of the pull request that the attendee opens with their solution.